When the Dynamic workflow size row is missing from `/config` in Claude Code, a settings file may already be providing the value; that file overrides `/config`, and the row stays hidden meanwhile. Otherwise, you can adjust how many agents Claude targets for dynamic workflows from that row or by running `/config workflowSizeGuideline=small`. Any change is picked up on your next prompt. The key to look for in settings files is `workflowSizeGuideline`.